Staff at a restaurant group use a Python terminal tool in which a secondary agent writes menu blurbs. They want to read the blurbs as they form instead of waiting for the finished batch.

Claude Managed Agents (beta) previews a subagent's text on that subagent's thread stream. With the Python SDK, pass the child thread's ID first, then `session_id` and `event_deltas`:

```python
with client.beta.sessions.threads.events.stream(
    child_thread.id,
    session_id=session.id,
    event_deltas=["agent.message"],
) as stream:
    for event in stream:
        match event.type:
            case "event_delta":
                print(event.delta.content.text, end="")
            case "agent.message":
                print()
                for block in event.content:
                    if block.type == "text":
                        print(block.text, end="")
            case "session.thread_status_idle":
                break
```

Each `event_delta` supplies a fragment in `event.delta.content.text`. Those fragments are best effort, so the loop renders the text blocks of the buffered `agent.message` as the authoritative version. `child_thread` is a thread whose `parent_thread_id` is not `None`.